# Code review: cost of a review-analysis script (Claude API, Python SDK)

The submitted script sends both of its calls to the same model and resends a 50KB document each time `ask` runs.

```python
import anthropic

client = anthropic.Anthropic()

def ask(large_document_text, question):
    return client.messages.create(
        model="claude-opus-5-6",
        max_tokens=16000,
        system=large_document_text,
        messages=[{"role": "user", "content": question}],
    )

def label(text):
    return client.messages.create(
        model="claude-opus-5-6",
        max_tokens=16000,
        messages=[{"role": "user", "content": f"Classify as positive or negative: {text}"}],
    )
```

I checked it against the three standard cost levers: caching repeated context, choosing the right model, and counting tokens ahead of time. Each one applies.

**Caching in `ask`.** The document repeats across calls. Add `cache_control={"type": "ephemeral"}` as a top-level argument, next to `model` and `system`. That turns on automatic prompt caching, the easiest form to adopt, in which the API caches the last cacheable block.

**Model in `label`.** A positive/negative label that must come back quickly is the narrow case `claude-haiku-5-5` is for: simple and speed-critical. It costs $0.10 per 1M input tokens and $0.50 per 1M output tokens. Switch to it, set `max_tokens=1024`, and pass `output_config={"effort": "low"}`. Leave `ask` on `claude-opus-5-6`, since Haiku 5.5 should be limited to simple tasks.

**No size check.** Nothing reports how large the input to `ask` is. Count it first and read `input_tokens`, which gives the figure needed to estimate cost:

```python
def input_size(system, messages):
    count_response = client.messages.count_tokens(
        model="claude-opus-5-6", messages=messages, system=system
    )
    return count_response.input_tokens
```